Half the jobs on a podcast studio's dashboard show a red "failed" badge, although the show notes that Claude Managed Agents produced are fine. The developer had treated every end-of-session notice as an error.

The notices are webhooks: signed POSTs that Anthropic sends to an HTTPS endpoint, with the event name in `data.type`. Besides the idle event, three types report session status:

- `session.status_run_started` fires when agent execution kicks off, on every transition to `running`, so one session can send it more than once.
- `session.status_rescheduled` reports a transient error that the session is already retrying automatically.
- `session.status_terminated` fires when the session ends, whether it completed or hit an error.

The terminated event alone therefore cannot justify a red badge. Payloads hold only the type and resource IDs, so the handler fetches current state, for example with `client.beta.sessions.retrieve(data.session_id)` in the Python SDK.